**Comparing Three Tool Groups in the Quartr Plugin for Claude**

The Quartr plugin in the Claude marketplace lists 24 tools. Fifteen of them fall into three groups that differ in size and in the verbs that open their names: documents and transcripts, watchlists, and keywords. The table sorts these tools by leading verb.

| Leading verb | Documents and transcripts (5) | Watchlists (7) | Keywords (3) |
|---|---|---|---|
| list | `list_documents` | `list_watchlists` | `list_keywords` |
| get | `get_document_summary` | `get_watchlist` | |
| read | `read_document`, `read_live_transcript` | | |
| search | `search_documents` | | |
| create | | `create_watchlist` | `create_keyword` |
| rename | | `rename_watchlist` | |
| update | | | `update_keyword` |
| delete | | `delete_watchlist` | |
| add | | `add_to_watchlist` | |
| remove | | `remove_from_watchlist` | |

All three groups have one tool that begins with list, and that is the only verb they all share. The document and transcript group is the one that uses read and search, and it includes the only listed name that mentions a transcript, `read_live_transcript`.

Watchlists and keywords overlap on create, through `create_watchlist` and `create_keyword`. Beyond that they diverge. The keyword group ends with `update_keyword`, while the watchlist group continues with names for renaming, deleting, adding to and removing from a watchlist. With seven tools, the watchlist group in Quartr's listing is more than twice the size of the keyword group.